An LLM gateway that carries Claude Code traffic may need to know which requests belong to the same user prompt. Claude Code 2.1.283 gave gateways a way to group them, on an opt-in basis. The opt-in is the variable below, and the gateway hint header that the release added for this grouping is named `x-claude-code-prompt-id`.

```
CLAUDE_CODE_GATEWAY_HINT_HEADERS=1
```